**The same mistake in a colleague's thread**

On Tuesday, Amara, a finance analyst, told Claude in a Slack thread that her company's fiscal year starts in February. Claude redid the figures. On Thursday, a colleague opened a new thread in the same channel and got numbers based on a January start.

A correction given to Claude Tag inside a thread fixes that thread only. To make it last, Amara follows her correction with an instruction to update channel memory, the information Claude saves about the channel:

```text
@Claude update your memory for this channel so this doesn't happen again.
```

With that message, Claude saves the correction and applies it in everyone's future threads in the channel. If Amara wants to see what was kept, she can ask `@Claude what do you remember about this channel?` and read the result.